`error_code` on a `code_execution_tool_result` error block can hold `invalid_tool_input` during programmatic tool calling, the Claude API feature where Claude's code calls a developer's tools (code execution version `code_execution_20260120` or later). The value means that the code execution tool received invalid parameters. It sits inside the response, unlike the `invalid_request_error` on `tool_choice`, which is an HTTP 400 error response. The code execution tool's own error reference explains how to resolve it.